**Our customer owns the EFS bucket, not us. A new file showed up under `review-cases/`. Whose move is it, and is there a deadline?**

It's the bucket holder's move, so here it's your customer's. That file is a Safety Case. Under Enterprise Frontier Safeguards (EFS) on Amazon Bedrock, one is written to `review-cases/` whenever automated review spots possible misuse, and it lists the transcripts that were flagged.

Whoever holds the bucket should read those transcripts, investigate, and save a response in the bucket as `review-responses/CASE_ID.json`, substituting the Case's own ID for `CASE_ID`. The deadline is 7 calendar days from the Case's arrival, so weekends count toward it. S3 event notifications on `review-cases/` and `review-notices/` help keep a Case from going unnoticed.